**Which kinds of local sessions support tags?**

*Our finance team heard that people can label their Claude work with a cost code. Does that cover every desktop product, and sessions inside projects too?*

It covers less than that. A user can set tags, such as a cost code, on a local Claude Code or Cowork session, meaning a session that runs on the user's own machine. The session must not be in a claude.ai project. There is also an organization-level condition: tags are available to eligible Claude Enterprise organizations, so being on Enterprise doesn't settle it alone. Users set the tags themselves. The Compliance API's local session endpoints are read-only and report the tags back to you in a `tags` object on the session.